**Phrasing variation in trigger scenarios**

Phrasing variation, in the plugin-dev plugin's agent triggering guide (agent-development skill), covers an intent that users commonly express in several ways. The guide tells Claude Code agent authors to collapse such wordings into one prose scenario that names the variation, rather than writing near-duplicate scenarios that differ only in the literal phrase. Its example:

> **Pre-PR sanity check.** The user signals (in any phrasing — "ready to open a PR", "I think we're done here", "let's ship this") that they're about to open a pull request.